Daniel has written a Python function that shows Claude's questions and gathers replies, and he needs the surrounding script that starts the conversation and prints the outcome. One of his machines has an older package version.

With the Python Claude Agent SDK, a working pattern passes `query()` an async generator as `prompt`, registers his `can_use_tool` callback (the function that handles approvals and clarifying questions), and prints the result on success:

```python
import asyncio

from claude_agent_sdk import ClaudeAgentOptions, ResultMessage, query


async def prompt_stream():
    yield {
        "type": "user",
        "message": {
            "role": "user",
            "content": "Help me decide on the tech stack for a new mobile app",
        },
    }


async def main():
    async for message in query(
        prompt=prompt_stream(),
        options=ClaudeAgentOptions(can_use_tool=can_use_tool),
    ):
        if isinstance(message, ResultMessage) and message.subtype == "success":
            print(message.result)


asyncio.run(main())
```

Before SDK 0.2.140, he must also register a `PreToolUse` hook that returns `{"continue_": True}`, which keeps the input stream open for `can_use_tool`.